# Decision guide: picking a mod policy for Claude Code

Mods are plugins that run code inside Claude Code. Each policy for them comes down to a few managed settings. The built-in guard mentioned below is a policy mod that Claude Code loads ahead of every mod a user installs.

**Should installed mods and all hooks be off, even your managed hooks?** Set `disableAllHooks` to `true`. Nothing is wider: your own organization's mods stop, every hook in settings files is disabled, and a managed `PreToolUse` hook can't block a call anymore. Custom status lines and `/goal` also stop.

**Should installed mods be off while settings hooks keep running?** Set the guard's `allowManagedModsOnly` option in managed settings, and enable no plugin that contains a mod.

**Should only your organization's mods run?** Set that same option, then install your mods so that they count as your organization's.

**Is any mod acceptable if it comes from a marketplace you approved outside claude.ai?** Three things are needed together: a marketplace allowlist that omits `skills-dir`, `disableSideloadFlags` set to `true`, and plugins synced from claude.ai stopped.

**Is any mod acceptable as long as your own mod checks it?** Install your mod and put it in `prependPlugins` alongside the guard:

```json
{
  "extraKnownMarketplaces": {
    "acme-tools": {
      "source": { "source": "directory", "path": "/opt/acme/claude-plugins" }
    }
  },
  "enabledPlugins": { "acme-guard@acme-tools": true },
  "prependPlugins": ["acme-guard@acme-tools", "sec-default@builtin"]
}
```

Here `acme-guard@acme-tools` is the organization's mod and `sec-default@builtin` is the guard. Leaving the guard out of that list removes it entirely, and its options stop applying.